# Settings page or API: two ways to see Claude spend by project tag

Claude Enterprise organizations using project tags (beta), which attach codes such as `cost_code` to projects, can read tagged spend in organization settings or pull it into their own systems.

**The settings page** suits a person checking numbers directly. It is open to Primary Owners, Owners, and custom roles that have both Analytics view and Billing view access. Under Organization settings > Usage > Spend by project, "Group by" selects the tag, "Period" and "Product" filter the results, and "Export CSV" downloads them. Figures run through the end of yesterday in UTC.

**The Analytics API cost report**, also in beta with paths and names that may change, suits recurring pulls. The Analytics API has to be turned on, and the Primary Owner, the only role that creates API keys, issues one with the `read:analytics` scope.

```
GET /v1/organizations/analytics/cost?starting_at=...&ending_at=...&time_bucket_width=1d&group_by[]=tags.claude_project[cost_code]&limit=1000
anthropic-beta: analytics-usage-cost-2026-08-24
```

With daily buckets, one call spans up to 31 days, which is enough for any month. Callers take on some extra duties:

- Read amounts as cents, possibly fractional, with the discount already applied. They may differ from the invoice.
- Continue paging while `has_more` is true, because each response stops at 1000 rows and an unfinished pull understates the total.
- Expect tag filter text, which is carried in the URL, to be able to appear in request logs.

The two routes also treat private projects differently. The settings page and its CSV show "Private project" in place of the name, whereas the Analytics API returns the real name, as do the Analytics dashboard and the Compliance API.